Can Anthropic staff reach the infrastructure that runs inference when you call Claude on the `bedrock-mantle` endpoint? They cannot. AWS manages that infrastructure, and Anthropic personnel are given no access to it, an arrangement called zero operator access. It applies to Claude in Amazon Bedrock, and it is what allows sensitive applications to be built wholly within the AWS security boundary.